**Questions and answers on the plugin-structure skill**

*What does it teach?* The plugin-structure skill, found in the plugin-dev toolkit of anthropics/claude-plugins-official, explains how a Claude Code plugin's directory is organized and how its `plugin.json` manifest is configured. It also covers the organization of commands, agents, skills and hooks, auto-discovery mechanisms, file naming conventions, and portable path references with `${CLAUDE_PLUGIN_ROOT}`.

*What makes Claude Code activate it?* Its README lists requests to "scaffold a plugin", "create a plugin", "organize plugin components", "understand plugin structure", "add commands/agents/skills/hooks", "set up plugin.json" and "configure auto-discovery". Asking about plugin architecture, best practices or `${CLAUDE_PLUGIN_ROOT}` usage also counts.

*Where are the advanced organization patterns?* They are in the reference file component-patterns.md. That file has patterns for commands, agents, skills, hooks and scripts, plus cross-component patterns. It also describes the component lifecycle of discovery and activation and gives best practices for scalability.

*Which skills pair with it?* The README names hook-development for creating plugin hooks, mcp-integration for integrating MCP (Model Context Protocol) servers, and marketplace-publishing for publishing plugins. The last two are marked "when available".

*How is it maintained?* Whoever updates the skill is told to keep SKILL.md lean and focused on core concepts, to move detailed information to references/, and to add new examples/ for common patterns. They should also update the version in the SKILL.md frontmatter and make sure all documentation uses imperative/infinitive form.